A QA analyst copying findings into tickets sees F1, F2 and F4 in a scan report and asks whether F3 was a false alarm. In `CLAUDE-SECURITY-RESULTS.md`, written by the Claude Security plugin for Claude Code, each `F<n>` is the finding's `id` copied exactly from `findings.json`. Findings arrive already in report order, so the report spec forbids renumbering, reordering or inventing ids. A gap in the numbering is a candidate the verification panel did not keep under that id, which is not always a rejection. The report may call it rejected only when a complete panel refuted it. It never uses that word when `coverage.adversarialCasualties`, `coverage.preExisting` or `coverage.lostCandidates` names the candidate, the last of these by candidate id. F3 could, for example, be a real flaw predating the reviewed change.